Extended thinking, the deprecated `budget_tokens` mode, is supported by five Claude model IDs: `claude-haiku-4-5-20251001`, `claude-opus-4-5-20251101`, `claude-mythos-preview`, `claude-opus-4-6` and `claude-sonnet-4-6`. On the last two it is marked deprecated. Its platforms are the Claude API, Amazon Bedrock, Amazon Bedrock (bedrock-runtime), Claude Platform on AWS, Claude Models on Google Cloud (both Anthropic managed and Google managed) and Microsoft Foundry. Coverage is uneven: Amazon Bedrock and Microsoft Foundry (hosted on Azure), for example, offer it only on Claude Haiku 4.5.